Lena is building an internal page that shows a friendly label beside each person's position in her company's Anthropic organization. To write the label table she needs the complete list of values that a member's position can take, spelled exactly.

The answer sits in the `anthropic_organization_user` data source of the Anthropic Terraform provider, which is public beta software. Its read-only `role` attribute is a String giving the User's organization role. The available values are "admin", "billing", "claude_code_user", "developer", "managed", "membership_admin", "owner", "primary_owner" and "user". That makes nine entries for her table, with underscores in the multi-word ones. She reads the value like this:

```hcl
data "anthropic_organization_user" "member" {
  user_id = var.user_id
}

output "member_role" {
  value = data.anthropic_organization_user.member.role
}
```

Since `role` is read-only, this data source reports the role and does not set it.